Backend developer Jonas Weber has a settings endpoint at `https://YOUR_BOOTSTRAP_HOST/user/bootstrap` and wonders how Claude Desktop will learn where to request tokens. His draft points at a login service on another domain.

In Claude Desktop's device-code bootstrap mode, where the server that returns each user's configuration is also the authorization server, Jonas publishes RFC 8414 metadata under the `bootstrapUrl` path. A trailing `/bootstrap` or `/user/bootstrap` is stripped to form the issuer base, so the app requests:

```text
GET https://YOUR_BOOTSTRAP_HOST/.well-known/oauth-authorization-server
```

His server answers with three fields:

```json
{
  "issuer": "https://YOUR_BOOTSTRAP_HOST",
  "token_endpoint": "https://YOUR_BOOTSTRAP_HOST/oauth/token",
  "device_authorization_endpoint": "https://YOUR_BOOTSTRAP_HOST/oauth/device"
}
```

His draft would fail as written. Each endpoint URL has to share the origin of `bootstrapUrl`, and Claude Desktop rejects metadata pointing off-origin, so both endpoints need to live on his bootstrap host.